An operations team keeps one Agent SDK session running for days to triage tickets, and the file that records the conversation keeps swelling. An engineer has been tempted to truncate it by hand.

Claude Code v2.1.287 or later can limit that growth itself for long `-p` or Agent SDK sessions. With `CLAUDE_CODE_TRANSCRIPT_LOCAL_GC` set to `1`, it checks the transcript file after each compaction and, once the file is larger than 5 MB, removes the history from before that compaction. On v2.1.296 or later, it leaves the file alone when removal would shrink it by less than 10%. Resuming the session restores the same conversation whether or not trimming happened.

A settings `env` block can't turn this on, so the engineer sets it in the environment that starts Claude Code:

```bash
export CLAUDE_CODE_TRANSCRIPT_LOCAL_GC=1
```